Every route served by the proxy in an MCP tunnel deployment sits one level below a parent hostname shaped like `abcd1234.tunnel.anthropic.com`. You don't choose that hostname, because Claude Platform assigns it when the tunnel is created. To copy it, open the tunnel in the Claude Console and find the **Domain** field in the **Connection** section, which also contains the tunnel token. The same detail page has a separate **Certificates** section. MCP tunnels, which reach MCP servers inside your private network, are in research preview.